**A fork that changed how the agent worked**

To speed up dependency upgrades, a fintech developer mounted a community fork from GitHub into her migration agent's session. The agent began following a procedure no one on her team had written. She had enabled file reading only and assumed the repository was just data.

A mounted GitHub repository is more than data in Claude Managed Agents (beta). An agent that has the `read` tool loads skills from the repository's `.claude/skills` directory and takes them as agent instructions. No review step comes in between, so whoever can write to that directory can supply instructions.

Repository files are untrusted input when someone outside the team can write them, and the concern holds whatever other tools the agent has. The recommended practice is to mount only repositories you trust.